**I thought only SessionStart hooks could set environment variables for Claude Code's later shell commands. Can a Setup hook do it too?**

It can. `Setup` hooks have access to `CLAUDE_ENV_FILE`, an environment variable that holds the path of a file for persisting variables. Variables that the hook writes to that file persist into subsequent Bash commands for the session, as they do with `SessionStart` hooks:

```bash
#!/bin/bash

if [ -n "$CLAUDE_ENV_FILE" ]; then
  echo 'export NODE_ENV=production' >> "$CLAUDE_ENV_FILE"
fi

exit 0
```

Append with `>>` so that variables set by other hooks are preserved. One exception applies: a hook that runs in PowerShell, whether through `"shell": "powershell"` or by default on Windows without Git Bash, doesn't get `CLAUDE_ENV_FILE`.